**Q: Am I right that the Courtroom5 connector for Claude is meant for people who go to court without a lawyer?**

Yes. Anthropic describes Courtroom5 as providing legal guidance to the roughly 80% of civil litigants who appear in court without an attorney. The Courtroom5 MCP connector, a link between Claude and that service, offers jurisdiction-aware case intake, deadline calculation and next-step guidance across all 50 states. Sonja Ebron, CEO and co-founder of Courtroom5, put the need this way in Anthropic's "Claude for the legal industry" announcement: "Most people don't know they have legal rights until it's too late to use them. Claude can now meet them where they are — in the moment they're scared and searching for answers."